A help desk technician at a manufacturing company keeps a spreadsheet that cross-references groups and roles, just to answer tickets such as "What can Luis actually do in Claude?" Luis sits in four groups, and the spreadsheet is usually out of date.

The "View effective role" option on the Claude Enterprise plan computes the answer. It shows the combined result across custom roles: every capability, admin permission, and connector, with the role that grants each one.

To open it, go to Organization settings > Members, find Luis, open the "⋮" menu on the right side of his row, and select "View effective role." The same option exists for groups in Organization settings > Groups. The view is read-only. It appears only for members whose role is set to "Custom" and who have at least one custom role assigned through a group.